A computational biologist distrusts prediction scores that have nothing to be compared with, and he wants known binders and non-binders tested alongside his designs. Binder Gauntlet, Anthropic's Claude Code skill for designing de novo miniprotein binders, recommends a reference panel for this: a FASTA file holding a few sequences, each with its public source.

Positives are the natural partner or a known binder, cut from a deposited complex. Negatives come in three kinds: a shuffled positive, one or two unrelated well-folded proteins of similar size, and one or two format-matched binders of other targets.

He can optionally add the target's closest human paralogue and the mouse or cynomolgus orthologue, which serve specificity and cross-reactivity checks. For a worked example, `sample/README.md` lists the public PD-L1 sequences, and `backtests.md` shows how they perform in the screen.